Verified key details from a golf-course operator are in hand, and an Organization Admin at a tee-time concierge company wants the key recorded so that it serves that operator and nobody else. She would rather click than script.

The Claude Console handles this for Enterprise Frontier Safeguards (EFS) on Claude Platform. On the Data retention page (platform.claude.com/data-controls/retention), she follows **Add key** under **Encryption keys** and selects **Use this key exclusively for one of your customers**.

The checkbox doesn't always appear. If it's absent, she closes the dialog box and adds the key with the Admin API, creating and validating the external key with `user_profile_id` set and stopping before the attach step. Her organization needs access to customer-managed keys, and during the beta she speaks with the Anthropic account team before registering the customer's key.